For a debugging screen in a parcel-tracking chatbot, a developer wants to list what Claude actually has as input at each step. The bot runs on Claude Haiku 4.5 with thinking and a tracking tool, and Claude Haiku 4.5 is a model on which the Claude API strips previous thinking blocks.

On such a model, the turn that delivers the tracking data (turn 2) has this input: tools, user message, thinking, text response, tool use, tool result.

When the customer writes again (turn 3), the input is: tools, user message, text response, tool use, tool result, second text response, new user message.

The thinking block appears in the first list and is absent from the second. It stays with its tool result, then drops out at the next user turn. Models that keep previous thinking blocks differ, so this listing does not apply to them.